**Someone in our Claude Enterprise org has a $500 limit and I want them at $750. When I approve their request, do I send the extra 250?**

Send the total, and send it in cents. When you approve an increase request through the Spend Limits API, `amount` becomes the requester's new per-user spend limit. It's a string in minor units of your billing currency, so $750.00 USD is `"75000"`. Passing `"250"` would set the limit to $2.50.

```python
import anthropic

client = anthropic.Anthropic()

client.beta.organization.spend_limits.increase_requests.approve(
    "slir_01AbCdEfGhIjKlMnOpQrSt", amount="75000"
)
```

This Python SDK call needs an Enterprise Admin API key with the `write:spend_limits` scope. Picking the figure is the admin's job, because an increase request holds no requested amount to copy from.